**Tired of typing the same flag every morning**

Priya, a front-end developer, has Claude Code check her pages in the browser almost every day. She wrote a shell alias that adds `--chrome` to `claude`, but the alias does nothing when she works in VS Code.

Claude Code's Chrome integration, which drives the browser through the Claude in Chrome extension, has an **Enabled by default** setting that replaces the alias. The CLI and the VS Code extension share this one setting, so Priya changes it once, in either place:

- In the CLI, she runs `/chrome` and selects the option that turns Chrome on by default.
- In the VS Code extension, she types `/chrome` in the prompt box and turns on the **Enabled by default** switch.

Claude Code then connects to Chrome without `--chrome`. The cost is higher context usage, because the browser tools and their instructions stay loaded.